**Decision guide: archive, delete, remove or sign out in the Anthropic Rust SDK**

The beta organization resources of the Anthropic Rust SDK do not share one verb for retiring something. Pick the method by the kind of object. Every chain below starts with `client.beta().organization()`.

| You want to retire | Call | Endpoint | Returns |
| --- | --- | --- | --- |
| A workspace | `.workspaces().archive(WorkspaceArchiveParams)` | `POST /v1/organizations/workspaces/{workspace_id}/archive` | `BetaWorkspace` |
| A service account | `.service_accounts().archive(ServiceAccountArchiveParams)` | `POST /v1/organizations/service_accounts/{service_account_id}/archive` | `BetaServiceAccount` |
| An invite | `.invites().delete(InviteDeleteParams)` | `DELETE /v1/organizations/invites/{invite_id}` | `InviteDeleteResponse` |
| An external storage entry | `.external_storage().delete(ExternalStorageDeleteParams)` | `DELETE /v1/organizations/external_storage/{external_storage_id}` | `BetaDeletedExternalStorage` |
| A user | `.users().remove(UserRemoveParams)` | `DELETE /v1/organizations/users/{user_id}` | `UserRemoveResponse` |

For workspaces and service accounts, archiving is the available route, since neither resource has a `delete` method. Both archive calls are POST requests, and both hand back the ordinary resource type.

Invites are deleted outright. That resource consists of `create`, `retrieve`, `list` and `delete` only, so there is no `update` to reach for.

With users there are two distinct actions to tell apart. `remove` is the DELETE request in the table. `sign_out(UserSignOutParams)` is a separate call, `POST /v1/organizations/users/{user_id}/sign_out`, and it returns a `BetaOrganizationUser` instead of a `UserRemoveResponse`. Choose `sign_out` when the goal is to sign the user out, and `remove` when the goal is to remove the user.

External storage also has a second action besides `delete`. `activate(ExternalStorageActivateParams)` sends `POST /v1/organizations/external_storage/{external_storage_id}/activate` and returns `BetaExternalStorage`, a different type from the `BetaDeletedExternalStorage` that deletion returns.